Quality teams and purchasing teams work in separate systems and separate departments, so a quality finding essentially never kicks off a sourcing action automatically today. That is the claim made in Anthropic's claude-for-manufacturing plugin, which has exactly one handoff that crosses between areas and bridges this gap. Because it is the only one, its schema is defined explicitly, and it is treated as the plugin's cross-area proof point. The handoff is the supplier-caused flag contract.